# Troubleshooting Claude Code: "the prompt to confirm went unanswered"

**Symptom.** A Claude Code session on a Fable model ends its turn with one of these lines:

```text
Fable limit reached · continuing on Fable 5.1 uses usage credits, and the prompt to confirm went unanswered · nothing was sent · answer it where this session is running, or /model to change
Fable 5.1 now uses usage credits · the prompt to confirm went unanswered · nothing was sent · answer it where this session is running, or /model to change
Claude stopped here because Fable 5.1 now requires usage credits.
```

**Cause.** Claude Code showed the mid-session consent prompt for Fable usage credits, and it was dismissed or closed with no answer.

**Variants.** The model name follows the session, so a Fable 5.2 session prints `continuing on Fable 5.2` or `Fable 5.2 now uses usage credits`. While Remote Control is connected, the first two lines can end differently: `Claude stopped here · send a message to be asked again, or switch models`. Versions before v2.1.257 opened the first line with `Fable 5 limit reached`.

**Fixes.**

1. Go to where the session runs, either the terminal or the application hosting it. Send another prompt and answer the consent prompt when it comes back.
2. For a background session, attach to it from the agents view before doing step 1.
3. If Remote Control is connected to a terminal session, you can also reply from your device and answer the prompt if it appears there.
4. Run `/model` and choose a model that doesn't bill usage credits.
5. If the prompt closes before you reach it, set `dialogExpiry` to a longer value or to `"never"`.